# Worked example: Bedrock with AWS SSO in Claude Desktop

A platform team wants Claude Desktop to use Bedrock for inference, with AWS SSO credentials and the `priority` service tier. The team needs to know which managed configuration keys apply and which release first shipped each one.

**General Bedrock keys.** The baseline configuration, listed under v1.3036.0 (2026-04-16), included five Bedrock strings: `inferenceBedrockRegion` (AWS region), `inferenceBedrockBearerToken` (AWS bearer token), `inferenceBedrockBaseUrl` (Bedrock base URL), `inferenceBedrockProfile` (AWS profile name) and `inferenceBedrockAwsDir` (AWS config directory). The Azure AI Foundry strings in that baseline, `inferenceFoundryResource` and `inferenceFoundryApiKey`, belong to a different provider, so the team skips them.

**Service tier.** The enum `inferenceBedrockServiceTier` arrived in v1.5186.0 (2026-04-28) with the values `flex` and `priority`.

**SSO details.** Four strings arrived in v1.6259.0 (2026-05-05): `inferenceBedrockSsoStartUrl`, `inferenceBedrockSsoRegion`, `inferenceBedrockSsoAccountId` and `inferenceBedrockSsoRoleName`.

Those names are MDM keys, used for plist or registry deployment. A team that delivers configuration by local file or bootstrap remote configuration writes the tier and the SSO details in JSON:

```json
{
  "inference": {
    "serviceTier": "priority",
    "credential": {
      "ssoStartUrl": "<string>",
      "ssoRegion": "<string>",
      "ssoAccountId": "<string>",
      "ssoRoleName": "<string>"
    }
  }
}
```

The nesting differs between the two groups. `serviceTier` sits directly under `inference`, while the four SSO fields sit one level deeper, under `inference.credential`. Of the keys in this plan, the SSO group shipped last, so v1.6259.0 is the release by which every key the team wants had appeared.